**Q: Someone told me a non-engineer drove one of the Claude Code Migration Kit's test ports using only the docs. True?**

A: That's correct. Run 2, on 2026-06-11, took place in Claude Code on a developer workstation and ported tinyexpr from C to Rust. Tinyexpr is a C expression parser of about 730 lines under the zlib license, with a function-pointer-heavy core. The run was a cold-start test: a non-engineer drove it following only the kit's docs. The kit's author was firewalled from the run, so every gap in the documentation became a logged finding instead of a question. The run notes mark it COMPLETE, with a full port as the result.